**What Anthropic says the Microsoft 365 connector does for collaboration**

The Microsoft 365 connector, which gives Claude access to a user's documents, communications and calendar, is described by Anthropic as a way to supply context. In its October 16, 2025 announcement, Anthropic said that with this access "Claude gains the context to collaborate more effectively." The company named three results for users: help reasoning through complex problems, making informed decisions and taking action faster.